A cited passage returned by the Claude API is located in one of three ways, and each way belongs to one kind of input. Character indices starting at 0 come from prose that the API has cut into sentences, which is the plain text type. Page numbers starting at 1 come from files whose text is also cut into sentences, which is the PDF type. Block indices starting at 0 come from material that the API doesn't chunk further, suited to lists and transcripts, which is the custom content type. Citations support these three document types only.